A customer-managed encryption key (CMEK) on Claude Enterprise is a key that your organization supplies so that covered data, such as chat content and project attachments, is encrypted with it. The key does not necessarily apply the moment it is added: it takes effect up to a day after you add it. Data written before that point counts as existing data and remains encrypted with Anthropic's key.